Claude for Teachers, Anthropic's free Enterprise offering for U.S. K-12 schools and districts, includes premium Claude capabilities. Anthropic names two examples. One is a set of teaching skills grounded in learning science. The other is a direct connection to academic standards, which covers all 50 U.S. states.